Mei develops a plugin inside a subfolder of her company's large repository. Her marketplace listing is set to follow releases, and she wonders whether a draft or a beta would count, and whether a colleague's GitLab plugin can work the same way.

The marketplace uses the `bump-plugin-shas` action from anthropics/claude-plugins-community. An entry flagged `releases-only` in its `tracking-config` file bumps to the commit that the latest published GitHub release's tag currently points at. The action reads `releases/latest`, counts only non-draft, non-prerelease releases, and dereferences annotated tags. For a `path:` subdirectory entry like Mei's, the release is the latest one of the whole repository, not one specific to her folder.

Her colleague can't use this mode. It supports github.com only: a flagged GitLab or Bitbucket entry is skipped with a warning, and its pin never advances.